**Deleting a memory store with AWS credentials**

A developer holding an AWS access key, secret key, session token, region and workspace ID can irreversibly remove a memory store, including its memories and memory versions, with this SigV4-signed command:

```bash
curl https://aws-external-anthropic.$AWS_REGION.api.aws/v1/memory_stores/$MEMORY_STORE_ID \
    -X DELETE \
    -H 'anthropic-version: 2026-10-21' \
    -H 'anthropic-beta: agent-memory-2026-07-22' \
    --aws-sigv4 "aws:amz:$AWS_REGION:aws-external-anthropic" \
    --user "$AWS_ACCESS_KEY_ID:$AWS_SECRET_ACCESS_KEY" \
    -H "x-amz-security-token: $AWS_SESSION_TOKEN" \
    -H "anthropic-workspace-id: $ANTHROPIC_AWS_WORKSPACE_ID"
```

This is the Claude Platform on AWS form of the beta Delete a Memory Store call.